**Release-day runbook: keeping file copying alive through an upgrade of self-hosted Claude Managed Agents on Kubernetes**

Scope: a self-hosted Claude Managed Agents deployment whose sandboxes run as Kubernetes pods and which uses the Files API, a preview feature. "File copying" means moving attached files into a sandbox and moving the agent's outputs back out. An extra container in each sandbox pod does this work, and its image is `cma-filesync`.

1. **Work from the right archive.** Run the commands from the top directory of the archive for the release that you're running. After an upgrade, that is the new archive.

2. **If copying is being turned on for the first time, rebuild the sandbox images first.** Every one of them, your custom images included, has to be built with the scripts and the `ant` version from the release's archive. A new sandbox pod that uses an earlier image can't run any session at all.

3. **Build and push `cma-filesync`.** Give `$REGISTRY`, `$TAG` and `$PLATFORM` the values that you used for the other images:

   ```bash
   docker buildx build --platform "$PLATFORM" -f kubernetes/filesync/Dockerfile -t "$REGISTRY/cma-filesync:$TAG" --push .
   ```

   This step recurs at every upgrade. Sandbox pods can't start without the image, so build it again from each new archive.

4. **Upgrade the sandbox chart, once per environment.** When you first turn copying on, this is the command that applies it. Substitute that environment's Helm release name, namespace, values files and any `--set` options:

   ```bash
   helm upgrade cma kubernetes/chart --namespace cma -f cma-values.yaml --wait
   ```

5. **Test with a fresh session.** A session that already had a sandbox when copying was turned on doesn't gain it, so an older session tells you nothing about whether the change worked.